**When Claude sends my TypeScript desktop driver an argument it can't act on, should I ignore the call or crash?**

Neither: refuse it with `ToolError`. With the beta computer toolset in Anthropic's Python and TypeScript SDKs, the driver (your class that operates the desktop) owns input checking, and you shouldn't depend on the SDK to do it for you. Inspect the fields each tool method actually uses. If the call can't run, throw `ToolError` in TypeScript or raise it in Python. Your message goes back to Claude, which can read it and send a corrected call.

```typescript
import { ToolError } from "@anthropic-ai/sdk/helpers/beta/toolsets";

// inside your driver class
protected override async key(
  ctx: BetaToolsetCallContext,
  input: BetaComputerKeyInput
): Promise<void> {
  if (!input.text) {
    throw new ToolError("key needs a non-empty text value");
  }
  await this.display.press(input.text, input.repeat ?? 1);
}
```